**Interview practice: "Explain tool use on Claude Platform in two minutes"**

*A strong answer.* "Tool use, or function calling, is how Claude gets connected to external tools and APIs. Some functions I define myself, and others Anthropic provides. Claude determines when to call one by looking at two things, the user's request and the tool's description. A weather function described as 'Get the current weather for a given location.' gives Claude something to match a weather question against. If the tool is a client tool, meaning that it runs in my application, the Messages API response has `stop_reason: "tool_use"`. My code performs the operation and sends back a `tool_result`."

*Follow-up: how many calls can such a response hold?* One or more. A response that stops with `tool_use` may contain several `tool_use` blocks, so a candidate who says "exactly one" has missed a case.

*Follow-up: is every Anthropic-provided tool run by Anthropic?* No. Server tools run on Anthropic's infrastructure, but an Anthropic-defined schema is not what makes a tool a server tool. `bash` and `text_editor` have such schemas and are still client tools, grouped with user-defined ones and executed in the developer's application.

*Follow-up: the functionality you need sits behind a Model Context Protocol (MCP) server. What now?* Claude Platform provides the MCP connector for connecting to MCP servers. Writing an MCP client of your own is a different task, and the guide for it comes from the Model Context Protocol project itself, at modelcontextprotocol.io.

*What interviewers listen for.* They want the two sources of functions, the role of the description, the exact stop reason, and the rule that the place of execution separates client tools from server tools.